**I'm new to all this. If I can't tell whether my way of authenticating is allowed, who at Anthropic should I ask? This came up with the old Claude Science desktop app.**

Ask Anthropic's sales team. For the Claude Science desktop app, which has now closed, questions about permitted authentication methods for a particular use case go to sales at anthropic.com/contact-sales. The app authenticated with OAuth tokens, and OAuth authentication is intended exclusively for purchasers of Claude Pro, Max, Team and Enterprise subscription plans, for ordinary use of Claude Science and other native Anthropic applications. Anthropic may enforce those restrictions without prior notice.